**No access yet to the self-hosted option?**

First check whether any Claude Console organization that you're a member of already has access. If one does, signing in at https://platform.claude.com and switching to it is the step to take. When none of your organizations has it, contact your Anthropic account team, which receives access requests for self-hosted Claude Managed Agents.